Creating, listing, updating and deleting playlists in the Zoom Video Management API uses two paths, as inventoried by the partner-built Zoom plugin for Claude. A new playlist comes from a POST to `/video_management/playlists`, the operation `createPlaylist`, and a GET on that path is `ListPlaylists`. Changing or removing an existing playlist requires its ID in `/video_management/playlists/{playlistId}`, where PATCH is `UpdatePlaylist` and DELETE is `DeletePlaylist`.